**How many rounds of checking does a plugin go through before it's listed?**

*I'm planning a release and want to know where a plugin can get flagged on its way into Anthropic's directory.*

There are three checkpoints before listing:

1. **The local command.** `claude plugin validate`, run in Claude Code on your machine, checks for syntax and schema errors.
2. **The portal.** The **Validate** button in the developer portal at claude.ai/directory/manage runs every validation check, including the directory's own README, license, and name checks, which the command skips.
3. **The scan after submission.** Once you submit, the plugin's files are checked again and a security scan runs.

The portal checks more than the command does, so a local pass covers only the first of the three.